**One repo, typed model constants and Bedrock IDs: can automated migration cope?**

*Experienced dev, skeptical of codemods. Some services use SDK constants, one goes through Amazon Bedrock.*

The `claude-api` skill's `/claude-api migrate` subcommand accounts for both. Before it edits, it classifies each file as a caller, a model definer, or an opaque string reference. It then swaps model IDs across all supported languages, and typed SDK constants are included:

```text
Model.CLAUDE_OPUS_4_8 → Model.CLAUDE_OPUS_5_5
```

For the Bedrock service, cloud platform detection applies. Platform-specific model ID formats are preserved, so the `anthropic.` prefix on Amazon Bedrock stays in place. The skill also skips changes for features that are unavailable on partner-operated platforms.